A product manager complains to Aisha that rejected expense submissions show a blank reply in the company chat tool. Aisha had registered her "must include a price" check as a `UserPromptSubmit` hook, the Claude Agent SDK callback that can block a prompt before Claude receives it.

A plain Python function is often the better fit, for two reasons. The rejection wording stays in her hands: as of March 9, 2026, a blocking hook left `ResultMessage.result` empty without passing on its reason. The check also sits visibly in her run function instead of being registered on the `ClaudeAgentOptions` object.

```python
def price_check(text):
    if re.search(r"\$\d+", text):
        return True, None
    return False, "I need a dollar amount to process this."

async def run_claude(msg):
    allowed, rejection = price_check(msg)
    if not allowed:
        print(rejection)
        return
    # open ClaudeSDKClient here
```

Anyone reading `run_claude` sees the rule and the message together.